`stream_to_file` is the response method that writes a downloaded plugin archive to disk in the Python SDK. For the Claude Enterprise Plugins API, the response comes from `client.organization.plugins.versions.with_streaming_response.download`, opened in a `with` block. The version ID is positional and cannot be `latest`; `plugin_id` is a keyword. The Enterprise Admin API key needs the `read:plugins` scope.

```python
import anthropic

client = anthropic.Anthropic()

plugin_id = "plugin_01Hq3vX8kZcN2mB7pR4tY9wL"
version_id = "pluginver_01Km7tL4pR9xF5sU2zV3jP6q"

with client.organization.plugins.versions.with_streaming_response.download(
    version_id,
    plugin_id=plugin_id,
) as response:
    response.stream_to_file(f"{plugin_id}_{version_id}.zip")
```